`running`, `completed` and `failed` are the three values of `status` on a `tool_result` block in the Claude Messages API. With `running`, the call is still in progress and accepts more results. With `completed`, the call has ended. With `failed`, it has ended too, but with an error. Only `running` makes a call async, which lets the application deliver a slow custom tool's output later while Claude carries on. Running results work on Claude Opus 4.8 and newer models. In batch processing, a `tool_result` block can't have a `status` field at all.